**Migration checklist: moving image workloads between the two Claude offerings on Google Cloud**

Claude is available on Google Cloud in two forms, Claude Models on Google Cloud (Anthropic managed) and Claude Models on Google Cloud (Google managed). Vision, meaning image input, has stable status on both, as it does on the other five supported platforms: the Claude API, Claude Platform on AWS, Amazon Bedrock, Amazon Bedrock (bedrock-runtime), and Microsoft Foundry. Stable status does not make the two interchangeable, so check the following before moving.

**From Anthropic managed to Google managed**

1. Find every image sent by URL or by a Files API `file_id`. The Google-managed offering takes only base64-encoded images embedded in the request, so each of these must be rewritten.
2. Review the largest requests. The request size limit on the Google-managed offering is lower than the Claude API's.
3. List any image features that run in Claude Managed Agents. The destination's vision table contains the Messages API and nothing else, so plan those features on the Messages API.

**From Google managed to Anthropic managed**

1. Existing base64 code uses one of the API's three source types, and the Anthropic-managed entry has no base64-only note.
2. Vision is listed there for Managed Agents as well as for the Messages API, which opens an agent design.

**If another cloud comes next**

The base64 rewrite carries over to Amazon Bedrock and Amazon Bedrock (bedrock-runtime), the two other platforms restricted to base64 sources. The missing Managed Agents row also recurs: Amazon Bedrock (bedrock-runtime) and Microsoft Foundry list vision for the Messages API only.